# Design note: an inventory table of plugin marketplaces

**Goal.** Keep a table of the plugin marketplaces (the places where Plugins live) in a Claude Enterprise organization, filled from List Plugin Marketplaces, `GET /v1/organizations/plugin_marketplaces` in the Claude API. The design applies only to Claude Enterprise, since the Plugins API excludes Claude Platform (Claude Console) organizations and organizations with HIPAA readiness enabled. The job is read-only: marketplaces are created, connected to a repository and deleted in claude.ai, not through this API.

**Credential.** The job authenticates with the header `Authorization: Bearer $ANTHROPIC_API_KEY` and sends `anthropic-version: 2026-10-21` beside it. Three kinds of key qualify:

- an Admin API key scoped `read:plugins`
- an Admin API key scoped `read:org_audit`
- a Compliance Access Key scoped `read:compliance_org_data`, accepted only while the Compliance API is enabled

The job uses the first, which fits the task and does not depend on the Compliance API being on.

**Primary key.** Rows are keyed on `id`. Its values begin with `marketplace_`, and `marketplace_01HxQ3v9KpZ2mTn8RwLc4Ys7` is a typical one.

**Columns.** Beyond `id`, each object in the response's `data` array supplies `name`, `owner`, `source`, `created_at`, `default_installation_preference`, `sync_status`, `last_sync_ended_at`, `last_sync_read_sha` and `type`. No column is needed for `type`, which is `"plugin_marketplace"` in every object. Four columns must allow null: `default_installation_preference`, `sync_status`, `last_sync_ended_at` and `last_sync_read_sha`. The `source`, `sync_status` and `default_installation_preference` columns are free text, because a value the API does not yet name is returned as stored.